Only the most recent 4 quarters, those for which year-over-year growth can be computed, go into the revenue growth chart of an earnings preview from the S&P Global plugin's earnings-preview-beta skill. A value of zero or above gets a green bar and a negative value gets a red one, through this line in the report template's `createRevGrowthChart` helper:

```js
backgroundColor: growthData.map(v => v >= 0 ? COLORS.green + 'cc' : COLORS.red + 'cc'),
```

Showing revenue and diluted earnings per share together takes two axes: bars against the left one, and a line against a right-hand axis named `y1`. That combination is the job of `createRevEpsChart`.